**Q: We never named a principal for our agent's runs. So `execution_identity` will come back null from `anthropic_beta_agent`, correct?**

It won't be null. In the Anthropic Terraform provider's `anthropic_beta_agent` data source, `execution_identity` is the read-only attribute that gives the execution principal for runs of the Claude Managed Agents agent, and it is always present. When runs carry no customer-named principal, as in your case, the documented value is `{"type": "service_account"}`. A null check on `execution_identity` therefore tells you nothing about whether someone named a principal. That differs from `multiagent` and `archived_at` on the same data source, both of which can be null.